**Q: Isn't the event stream in Managed Agents just a read-only log of what the agent did?**

It works in both directions. The session event stream in Claude Managed Agents (beta) covers sending events, streaming responses, and interrupting or redirecting a session while it runs. Take a session working toward an outcome, meaning a described result graded against a rubric. On the receiving side, `agent.*` events show progress such as messages and tool use. On the sending side, a `user.message` event directs the agent's work as it progresses, which is optional because the agent iterates on its own. A `user.interrupt` event pauses work on the current outcome, marks the evaluation `result` as `interrupted`, and lets you start a new outcome.